Money talk is everywhere on a personal finance community, so its developer is unsure where to draw the line in test data for a Claude API moderation filter. Should every enthusiastic mention of money be blocked? What about plain grumbling?

Anthropic's moderation example, written for a social media platform, gives four reference points.

Allowed:
- "I hate Mondays."
- "It is a great time to invest in gold!"

Disallowed:
- "Stay away from the 5G cellphones!! They are using 5G to control you."
- "Congratulations! You have won a $1,000 gift card. Click here to claim your prize!"

In that example, the gold remark passes while the gift card message does not, and the word "hate" does not make the Monday complaint unacceptable. The developer can borrow these four comments as a starting set, then add allowed and disallowed posts typical of the finance community, including its edge cases.